A veterinary clinic chain uses Claude to turn dictated exam notes into visit summaries. On the same morning, its developer finds two problems: an invoice line she doesn't understand, and an API error on some summary requests. She drafts one long ticket covering both and wonders where to send it.

The clinics use Claude Models on Google Cloud (Anthropic managed), which is the Claude API run by Anthropic and reached through a Google Cloud project. Support for this offering is split between two providers. Google Cloud Support handles account, access, and billing matters. Anthropic Support handles Claude itself, including models, API errors, and rate limits.

Her draft should therefore become two tickets. The invoice question goes to Google Cloud Support at cloud.google.com/support. The API error goes to Anthropic Support at support.claude.com/en/articles/9015913-how-to-get-support.